**Clinical Trial Forecast: citing an attached document by path**

In the Clinical Trial Forecast skill from Anthropic's anthropics/life-sciences repository, a run's documents (papers, protocols and regulatory documents) are kept under sources/docs/. An attached document that has no identifier of its own is cited by its path, using the URL citation form:

```
[URL sources/docs/<name>]
```

Here `<name>` stands for the name of the file in that folder.